**Two levels, one object: where each key of a Claude API tool belongs**

A tool that a developer defines for the Claude API is a JSON object with an outer level and an inner level. The outer level describes the tool itself, and the inner level describes the arguments Claude passes to it.

```json
{
  "name": "write_file",
  "description": "Write text to a file",
  "eager_input_streaming": true,
  "input_schema": {
    "type": "object",
    "properties": {
      "path": {"type": "string"},
      "contents": {"type": "string", "description": "Full file contents"}
    },
    "required": ["path", "contents"]
  }
}
```

| Key | Level | Purpose |
|---|---|---|
| `name` | outer | Identifies the tool; always needed |
| `description` | outer | Explains the tool to Claude; always needed |
| `input_schema` | outer | Holds the JSON Schema for the inputs; always needed |
| `eager_input_streaming` | outer | Streams this tool's input without buffering |
| `type` | inner | Has the value `"object"` |
| `properties` | inner | Maps each parameter name to its schema |
| `required` | inner | Lists the mandatory parameters |

The streaming flag is a sibling of `name` and `description`, so it does not go inside `input_schema`. A file writer is a typical candidate for it, since `contents` carries an entire file that the API would otherwise hold back until it is complete and validated. The flag reaches only the tool that carries it. In a streamed request with several user-defined tools, each definition gets its own copy, as long as the client can cope with invalid JSON.

A parameter becomes optional by being absent from `required`. Both `path` and `contents` are listed above, which makes both mandatory. A `get_weather` tool with `location` and `unit` parameters and `"required": ["location"]` demands a place and leaves the unit optional. The array is reserved for parameters that are truly required, and the others should have defaults.